"How to scale agentic coding across your engineering organization" is an Anthropic article about moving from isolated experiments with agentic coding tools to organization-wide adoption. Drawing on work with engineering teams across different industries, it reports a common pattern: successful adoption depends less on the specific tool and more on how an organization approaches four areas. Those areas are workflow changes, skill development, team dynamics and success measurement.